**Can I stash the PKCE verifier in the browser while the user is off approving Linked billing? Feels simpler than keeping it server-side.**

Keep it on your back end. When a customer clicks the link button in Linked billing (Claude Platform OAuth beta), your back end's first job is to create two values: a `state` value and a PKCE code verifier, a random secret that proves your back end started this approval. Store both on the back end, tied to the browser session and to the customer's record.

Each is needed after `auth.claude.com` sends the browser back. You compare the callback's `state` with the stored one, which shows that the same browser returned, and you send the verifier along with the code in the code exchange.